An unsigned estate document and an account titled contrary to the estate plan are different problems and appear in different places. The first lives inside one document, so it is reported as a Step 2 observation among the per-document insights. The second only shows up by setting account data against the plan's intent, so it is a Step 5 comparison. Keeping these separate is an instruction of the estate-and-tax-brief skill, which ships in Claude for Financial Advisors and treats cross-system titling and beneficiary mismatches as its job.